"Using Helpers for Remote Users" is a Windows Zoom Video SDK mistake flagged in the SDK Architecture Pattern guide of the Zoom plugin, in Anthropic's knowledge-work-plugins repository. Helpers are singletons such as the video helper, and they control only your own streams: `startVideo()` starts your camera and `stopVideo()` stops it. For a remote user's video, the guide says to subscribe through that user's canvas instead.

```cpp
// WRONG - helpers control YOUR streams only
sdk->getVideoHelper()->startVideo();  // Starts YOUR camera
sdk->getVideoHelper()->stopVideo();   // Stops YOUR camera

// CORRECT - subscribe to remote users via their Canvas
remoteUser->GetVideoCanvas()->subscribeWithView(hwnd, ...);
```